**What were the original Claude Code SDK package names, and why does old code read `total_cost`?**

*I inherited a mid-2025 script built on the Claude Code SDK. What were the TypeScript and Python packages called when they launched, and why does one file use `total_cost` while another uses `total_cost_usd`?*

Both SDKs were released with Claude Code 1.0.23 on June 16, 2025. The TypeScript SDK was imported as `@anthropic-ai/claude-code`, and the Python SDK was installed this way:

```
pip install claude-code-sdk
```

The two cost names reflect a rename. Claude Code 1.0.22, dated June 12, 2025, changed the SDK field `total_cost` to `total_cost_usd`. The file reading `total_cost` uses the name from before that change, and `total_cost_usd` is the name that replaced it.